`output-300k-2026-03-24` is a beta that raises the `max_tokens` cap to 300,000 for Claude Message Batches, which are groups of Messages API requests processed asynchronously. It applies on supported models only; Claude Opus 5.6 and Claude Sonnet 5.6 are not among them. In the Claude Java SDK it is enabled by passing its name to `.addBeta(...)` on the beta `BatchCreateParams` builder.

```java
import com.anthropic.models.beta.messages.batches.BatchCreateParams;

// request is a BatchCreateParams.Request for a supported model
client.beta().messages().batches().create(BatchCreateParams.builder()
    .addBeta("output-300k-2026-03-24")
    .addRequest(request)
    .build());
```